Several agreement cards appear in Anthropic's portal, and the admin of a survey-analysis platform can't tell how many to accept so that both her analysts and the platform's clients are covered by the safeguards program.

One is enough. The current terms on the **Enterprise Frontier Safeguards** card in the Verification Portal (portal.anthropic.com) cover the company's own use of Enterprise Frontier Safeguards (EFS) and its customers' use together. Any other terms card there concerns separate terms, so accepting one of those doesn't replace the EFS acceptance.

Before accepting, she checks that the card under **Programs** mentions customers; if not, she chooses **Customer use** when asked, which the company can't reverse itself. If the company already accepted the current terms, she needn't repeat it. She then follows the card's setup steps until they send her to the Claude Console.